**Credentials for Set Connector Request Block**

Set Connector Request Block, the Claude API endpoint that blocks one directory connector for an organization, accepts an Admin API key with the `write:connector_requests` scope. A call can pass the key as a bearer token:

```bash
-H "Authorization: Bearer $ANTHROPIC_API_KEY"
```

The endpoint belongs to the Connectors API, which is in beta and open to Claude Enterprise organizations only. Besides the key, each request needs the header `anthropic-beta: ce-connectors-2026-09-16`.